**I assumed the product-legal plugin from claude-for-legal separates work by client for everyone as soon as it's installed. Isn't that how matter workspaces work?**

No, the default state is off. Matter workspaces, the plugin's way of keeping each client's or engagement's context separate, are aimed at private-practice users, and in-house users simply run at practice level only. There are two ways the feature gets turned on. It is enabled at cold-start, the plugin's first-run interview, for users in private practice. It can also be enabled by editing the `## Matter workspaces` section of the practice-level CLAUDE.md, which is the practice profile at `~/.claude/plugins/config/claude-for-legal/product-legal/CLAUDE.md`.